**Which beta string goes with `code_execution_20260120`?**

*The old tool had a dated header that matched it. I can't find the 2026 equivalent.*

There isn't one to find. Starting with `code_execution_20250825`, the code execution tool on the Claude API needs no beta header, and that holds for `code_execution_20260120` and `code_execution_20260521` as well. The header you remember, `code-execution-2025-05-22`, went with the legacy Python-only tool type `code_execution_20250522`.

For a current version, declaring the tool in the request is enough. With the Python SDK:

```python
import anthropic

client = anthropic.Anthropic()

response = client.messages.create(
    model="claude-opus-5-6",
    max_tokens=4096,
    messages=[{"role": "user", "content": "Calculate the square of 48271"}],
    tools=[{"type": "code_execution_20260120", "name": "code_execution"}],
)
```